Drone-survey imagery sits behind AWS request signing at a mapping company, and a teammate set up Claude's access by hand. The developer's sync script can edit most logins, yet not this one, nor another that carries extra JWT claims.

Both are read-only in the Claude Tag API (beta, Claude Enterprise organizations only), because their configuration goes beyond what the API supports. A credential in a Claude Tag Bundle becomes read-only in two such ways:

* Its `auth.type` isn't one of the four that the API can add: `bearer`, `basic`, `gcp_service_account_key` or `oauth2_jwt_bearer`. Examples are `aws_sigv4` and `oauth2_authorization_code`.
* It has a setting that the API lacks, such as a limit on HTTP methods, another port, or extra JWT claims.

The script can still read both, but updates and deletes return `400` with `credential_read_only`. People edit them in claude.ai.